Three organizations under one account can have three different retention states. If the first has an arrangement that keeps prompts and Claude's responses from being stored at rest, and the other two were created later, those two do not pick it up automatically. Each needs its own enablement by the Anthropic account team, because zero data retention (ZDR) is turned on per organization and does not carry over to new organizations through a shared account.